A header value of type `bytes` raises an error in the `anthropic` Python SDK 1.x, which makes it one of the breaking changes from 0.x. Any such value has to be converted with `.decode()` before it is handed to the SDK as a custom header.

```python
job_id = b"job-42"

# Raises on 1.x
client.with_options(default_headers={"X-Job-Id": job_id})

# Works on 1.x
client.with_options(default_headers={"X-Job-Id": job_id.decode()})
```